Trying the Claude API in a web browser before building an integration is possible at `platform.claude.com/playground`. That address belongs to the playground, a part of the Claude Console. When the time comes to use the API from a program, two things must be in place: some method of authentication and a Claude Console account. Together these make up the prerequisites for the Claude API.